**Hands-free mode in Claude's voice mode**

Hands-free mode is the default of the two ways to talk in voice mode, Claude's spoken conversation feature. In it, Claude listens continuously and responds when the speaker finishes a thought. It is designed to handle natural pauses without cutting the speaker off, so there is no need to rush. Quiet environments give the best results. If Claude does interrupt, the user simply starts speaking again, and Claude stops and listens.